An agent that commits staged work through the Claude Agent SDK might have a single entry in its allowed tools option, which is named `allowed_tools` in Python and `allowedTools` in TypeScript:

```python
allowed_tools=["Bash(git commit *)"]
```

Viewing the staged changes requires no further entry. The command that shows them counts as read-only, which is why Claude can run `git diff --staged` without it being listed.